**Billed** and **List price** are two columns in the **Spend by channel** table on the Claude Tag analytics page, `claude.ai/analytics/claude-tag`, which tracks spend for Claude in Slack. The table shows both columns when the period you pick falls within the current month. For usage that a promotional credit covers, **Billed** reads $0.00, while **List price** shows that usage at its list price.